**dd-checklist: HR / People and Environmental / ESG diligence**

Within the dd-checklist skill, which Anthropic publishes in the private-equity plugin of anthropics/financial-services, HR / People due diligence has six items: org chart and headcount trends, compensation benchmarking, benefits and pension obligations, key employee retention risk, culture assessment, and union/labor agreements. Environmental / ESG (environmental, social and governance) diligence applies only where applicable and has three: environmental liabilities, regulatory compliance history, and ESG risks and opportunities.